Every Monday, new hires arrive at the logistics firm where Hana automates onboarding. Her script should check who already has a Zoom account and create accounts for those who are missing.

The Zoom SCIM2 API, which manages Zoom users and groups, covers both jobs on the `/scim2/Users` path. In the Zoom Plugin's SCIM2 reference, kept in Anthropic's knowledge-work-plugins repository, the two operations appear as:

```
GET  /scim2/Users   List users      userSCIM2List
POST /scim2/Users   Create a user   userScim2Create
```

Hana's script calls `GET /scim2/Users` to list users, compares the result with her roster, and sends `POST /scim2/Users` for each person who is absent. If she names her functions after the operation IDs, the identifiers that label each operation, she should copy the casing exactly: `userSCIM2List` for listing and `userScim2Create` for creating.